**I'm new to MCP and my first tool doesn't take any arguments at all. What am I supposed to put for its input schema?**

SEP-1613, the Model Context Protocol (MCP) proposal created on 2025-10-06, lists four valid `inputSchema` values for a tool with no parameters:

- `true` accepts any input and is the most permissive.
- `{}` is equivalent to `true` and accepts any input.
- `{ "type": "object" }` accepts any object with any properties.
- `{ "type": "object", "additionalProperties": false }` accepts only the empty object `{}`.

The last one is the strictest, since an object with any property fails validation. Setting `inputSchema` to `null` is not allowed. SEP-1613 preserves the design as accepted and doesn't reflect later protocol changes, so check the current MCP specification before you ship.